Raw input, a sample layout and the actual request can all share one prompt to Claude if each has its own place. Begin with who Claude is and what the job is, fence the input inside XML tags such as `<data>`, show the sample, and finish by naming the items to process. Here the arrangement is applied to supplier reviews:

```text
As a Procurement AI, your task is to review our suppliers. Here is our supplier data:
<data>
{{DATA}}
</data>

Output following this example format:

<supplier>
  <name>Example Co</name>
  <overview>A 50-word summary.</overview>
</supplier>

Now, review SupplierA and SupplierB using this format.
```

This is the prompt pattern for constraining Claude with an example.